`mcpScheduledTaskApprovalLifetimeDays`, the key that governs how scheduled tasks get approval to exchange files with managed MCP servers, doesn't limit a user who is at the computer during a run. In Claude Desktop on 3P 20.10192.0 or later, that user can allow files in the run whatever the key's value. When the user allows a tool's call and the call sends or returns a file, Claude then asks about the file, unless the approval prompt already showed it. If five minutes pass without an answer, Claude doesn't exchange the file.